A subscription to an MCP event type may still be running long after the client read the `events/list` response that described it. For this reason SEP-3415 (2026-10-05, Final, Model Context Protocol revision `2026-07-28` onward) allows adding optional fields but advises against (SHOULD NOT) dropping a field, renaming it, changing its type or shrinking an enum. The guidance covers both `inputSchema` and `payloadSchema` throughout the life of the type's `name`, and the Events extension calls it additive schema evolution.